`servers/documents/` is the directory of Anthropic's experimental Claude for Healthcare plugin that holds the source of the Contract Reasoning server, the local MCP server that owns the skill's database and document extraction. The code consists of plain runnable `.mjs` files that use `node:sqlite`, and there is no build step. The plugin's `.mcp.json` runs `src/index.mjs` directly.